The Intuit QuickBooks Plugin for Claude offers two kinds of sales and performance analysis. It can break down sales by customer or by product, which shows a business what is driving its revenue. It can also benchmark the business's results against similar businesses in the same industry and region.